Only the overspenders matter when a manager asks which of 20 employees broke their budget limits, yet traditional tool use loads thousands of expense line items into Claude's context across 20 model round trips. A single script can make every lookup and hand back just those names, shrinking hundreds of kilobytes into a few lines. Claude writes and runs that script through programmatic tool calling on the Claude API, inside a code execution container.